**How Claude Code managed values combine with user and project settings**

Managed values in Claude Code, set by an organization's administrators, take precedence over user and project settings, with a few security-sensitive exceptions. Array settings such as `permissions.allow` and `permissions.deny` merge: entries from lower-precedence settings are added to the managed settings that apply, so developers can extend a managed list but cannot remove its entries. Three settings behave differently. For `fallbackModel`, `availableModels`, and `modelPicker`, the managed value replaces the lower layers with no merging.